Thirty seconds before a live demo, the developer of a veterinary appointment assistant has a doubt. She is about to create Claude Managed Agents sessions from her terminal with `ant`, the command-line tool for the Claude API, and she cannot say for sure whether the terminal points at the demo workspace or at the one her team experiments in. Her shell startup file also exports a few variables she hasn't read in months.

One command settles both worries:

```bash
ant auth status
```

It confirms the organization and the workspace that her `ant auth login` sign-in belongs to. It also prints a warning when an environment variable is overriding that login, which is the case where having signed in correctly is not enough. If the organization and workspace match the demo and no override warning appears, she can go ahead.